Amazon Bedrock exposes Claude to C# applications through two endpoints, and the Anthropic C# SDK doesn't use one class for both. If the application targets the `InvokeModel` API on `bedrock-runtime`, its client is `AnthropicBedrockClient`. If it targets `bedrock-mantle`, the client is `AnthropicBedrockMantleClient`, whose `MantleAwsClientOptions` config object may be passed or left out. Either way, the project references one separate NuGet package: `Anthropic.Bedrock`.